Domain filters on the web tools of Claude Managed Agents show up in two different ways while a session runs. Filtered search results just go missing, because `web_search` drops whatever its list excludes without reporting it. A blocked fetch is visible, since `web_fetch` hands the agent an error result. A client watching session events can recognize that case by an `agent.tool_result` event that has `is_error: true` and content naming `url_not_allowed`.